**What's the `wrkspc_` value in my response headers?**

*Dumping headers from a Claude API call while debugging, and there's one I don't recognize next to `request-id`. What is it?*

That's `anthropic-workspace-id`. A workspace is a division of your organization that separates projects, environments, or teams, and this header names the one that your API key or access token resolved to. Claude API responses send it together with `request-id` and `anthropic-organization-id`:

```http
HTTP/1.1 200 OK
request-id: req_018EeWyXxfu5pfWkrYcMdjWG
anthropic-organization-id: 0d0e7a3b-52f1-4c7e-9a51-3f6f2f7c1b9e
anthropic-workspace-id: wrkspc_01JwQvzr7rXLA5AGx3HKfFUJ
```

Workspace IDs begin with `wrkspc_`. Requests that resolve to the default workspace get the header as well, holding that workspace's own ID. You won't see it when the credential resolves to no workspace, as on Admin API requests, or when the request fails before authentication completes.